A teaching assistant is preparing a Terraform demo for a cloud course and wants only a handful of skills on the projector. One student suggests setting the limit to zero to switch the listing off and asks whether that would return nothing.

It would return everything. In the Anthropic Terraform provider (`anthropics/anthropic`, currently a public beta), the `anthropic_beta_skills` data source has an optional number argument, `max_items`, that sets the maximum number of items to fetch. When `max_items` is unset or 0, all items are fetched.

```hcl
# At most five skills
data "anthropic_beta_skills" "demo" {
  max_items = 5
}

# All skills, the same as leaving the argument out
data "anthropic_beta_skills" "full" {
  max_items = 0
}
```

For the demo, the assistant uses the first block, and its read-only `items` list holds no more than five entries.